Three finished jobs for the same bracket show almost identical time per piece at the welding step, and the production planner doubts that real runs repeat so closely.

The data-consolidate skill in the Claude for Manufacturing plugin looks for this pattern in the second test of its backflush check, which asks whether booked hours were posted rather than measured. The first test compares a row with the routing's planned time; the second compares production work orders with each other. For each part and operation with two or more closed work orders, Claude compares run hours per unit in code. When two or more are within about 1% of each other, every one of them is marked `probable_standard`. If the planner's jobs came out at 0.250, 0.251 and 0.252 hours per unit, all three would carry the flag. The flag is probable, not proven.